`references/abuse-protection.md` ships with the `build-mcp-app` skill, which is part of the `mcp-server-dev` plugin in anthropics/claude-plugins-official and teaches how to add interactive widgets to an MCP server. The file covers four topics: Anthropic egress CIDRs (the IP address ranges for Anthropic's outbound traffic), tiered rate limiting, the `trust proxy` setting and response caching.